**Q: Is "DRI-ing Your Career" Anthropic's official career advice? I saw it on claude.com and assumed so.**

No. "DRI-ing Your Career" is a webinar listed on claude.com, but its listing states: "Views expressed are the speakers' own, not Anthropic's." The session belongs to the "Guest Lecture: Leadership in Engineering" series and is dated October 13, 2026, from 10:00 to 11:00 AM PT. Its featured speakers are Jean Hsu, VPE at Circuit & Chisel, and Cate Huston, Fractional CTO at Twill. Anything said in that hour about being the DRI (Directly Responsible Individual) for one's own career should be attributed to those speakers rather than to Anthropic.